**A colleague mentioned the Pyvar Market Risk plugin for Claude, and I've been assuming it runs the risk functions against pyvar's own online service. Have I got that right, and what does the plugin actually come with?**

Yes, that matches the listing in the Claude marketplace on claude.com. Under "What's included", the Pyvar Market Risk plugin shows a skill named `pyvar-market-risk`. The skill's description begins: "Run pyvar's 71 market-risk functions on the live pyvar.com API". The 71 functions are therefore pyvar's, and the skill runs them on the live API at pyvar.com. They include Value at Risk (VaR), Expected Shortfall and stress tests.